A product manager needs a quick number from the company's data warehouse but does not want to wait for an analyst to write a long query. She asks whether a coding assistant is useful outside engineering.

At Ramp, the financial operations platform, it is. Zack Field, Engineer at Ramp, said in Anthropic's customer story about Claude Code: "We're seeing usage across product, design, data teams, and definitely engineering." Field singled out one area: "The data use cases are particularly interesting—allowing team members to interact with our Snowflake data warehouse using natural language instead of writing complex queries." In Field's description, Ramp team members ask questions of the Snowflake warehouse in plain language through Claude Code rather than composing complex queries themselves.